The MCPJam connector for Claude, which links Claude to MCPJam projects for testing and improving MCP (Model Context Protocol) servers, has two prerequisites. Its Claude marketplace listing states them this way: "An MCPJam account and access to a project are required." Both conditions apply, so holding an account is not enough unless the user also has access to an MCPJam project.